**Q: Does `auth.claude.com` identify itself when it sends the browser back to my app? And does that include failed approvals?**

Yes to both. Claude Platform OAuth implements authorization server issuer identification (RFC 9207), the standard under which an authorization server names itself in its response. Every redirect from `auth.claude.com` to your app carries an `iss` parameter.

Error redirects are included. When a person declines, for example, your redirect URI receives `error`, `error_description`, `state`, and `iss` as query parameters. The parameter comes only with a redirect, though: for an expired or already used `request_uri` (the value returned by a pushed authorization request), `auth.claude.com` displays an error page and never redirects. The service is in beta, so this behavior can change.